Nadia, a cell biologist, has a table of cell positions recorded during a scratch assay. She has been pasting still plots side by side to show her lab how the gap shrinks, and the movement gets lost.

Claude Science, which now runs inside Claude, can turn this into an animation. She adds Claude Science, opens a chat on a computer, attaches her time-varying data, and asks for one: "Animate how these cells close the wound." Without measured data, she could ask Claude to run a simulation and then request an animation of it.

Two limits apply. The new version of projects (beta) doesn't offer animations, so she starts the chat outside a project. The animation file also carries the data it shows, so she checks it before sharing the chat or that single result.